**Delivering a session event from Ruby and keeping it in your trace**

Two details matter when a traced Ruby application sends a session event through the Anthropic SDK. Placement is one: put the call in a `tracer.in_span` block so that it links to your OpenTelemetry trace. Spelling is the other: the chain runs through `beta`, `sessions` and `events`, and the last word carries a trailing underscore, giving `client.beta.sessions.events.send_`.

```ruby
tracer.in_span("summarize_issues") do
  # the session event goes out via client.beta.sessions.events.send_
end
```